**Q: After a refusal, my request fell back to Claude Opus 4.8 and the answer had no thinking. I never turned thinking off. Why?**

Your request probably doesn't include `thinking` at all. With the Claude SDKs' beta refusal fallback middleware, which retries refused requests on a model from your fallback list, a request that omits `thinking` gets whatever default the fallback model has. On Claude Opus 4.8, that default is no thinking.

To keep thinking across the fallback, state it explicitly on the original request:

```json
{"thinking": {"type": "adaptive"}}
```

Each retry starts from the original request, and a field that the fallback entry leaves out keeps the request's value, so the adaptive setting carries into the retry.